**Briefing: The Jurisdiction Delta Check for SaaS Contracts**

A legal team's playbook, its set of standard contract positions, applies one governing-law preference globally, while enforceability varies materially. The saas-msa-review skill, part of the Commercial Counsel plugin in Anthropic's claude-for-legal repository, addresses this gap with a jurisdiction delta check. Claude is instructed to compare the contract's actual governing law against the top divergences before accepting playbook positions at face value.

The skill names five divergences and marks each one `[jurisdiction — verify]`.

| Topic | What the skill says |
|---|---|
| Non-solicits and non-competes | Unenforceable in California (Bus. & Prof. Code §16600), restricted in many EU jurisdictions, enforceable with limitations elsewhere |
| Auto-renewal | California, New York (GBL §527-a) and Illinois (815 ILCS 601) have specific consumer/B2B notice requirements, and other states vary |
| Liability exclusions | EU and UK unfair contract terms rules (UCTA 1977, Consumer Rights Act 2015) constrain consumer exclusions, and some US states limit excluding gross negligence or willful misconduct |
| Indemnification | Some states void indemnification for the indemnitee's own negligence |
| Confidentiality term | Some jurisdictions limit "perpetual" confidentiality to a reasonable period |

Where a playbook position collides with enforceability under the contract's law, the skill supplies this wording for the flag:

```
Your playbook prefers [X], but this contract is governed by [Y] law where [X] is [unenforceable / restricted / subject to statutory override]. `[jurisdiction — verify]`
```

The plugin describes every output as a draft for attorney review rather than a legal conclusion, and a lawyer reviews, verifies and decides.